**Blocking one specific MCP server from a project's `.mcp.json`**

Sometimes a particular MCP server in an unfamiliar repository is the thing you want to keep out of a `claude -p` run. Options such as `--bare` or `--setting-sources user` drop all of the project's `.mcp.json` servers, but Claude Code can also refuse an individual server identified by its name. To do that, add an entry for the server to `disabledMcpjsonServers`.